Claude Platform's Pricing page, published at platform.claude.com/docs/en/about-claude/pricing, is the complete record of Claude pricing. It goes beyond base token prices, such as $2 per million input tokens and $10 per million output tokens for Claude Sonnet 5.6, and also includes batch discounts and prompt caching rates. The price of a cache read differs by model, so no single figure applies to all Claude models.